**Diagnosing a long Claude Opus 5.6 session: expired cache and lost summaries**

Long agent sessions on the Claude API can run into two separate problems. Check each one in turn.

**1. Do any commands run past 5 minutes?**

Five minutes is the default duration of the prompt cache. Claude Opus 5.6 can be more inclined to launch lengthy commands or tests, and the cache may lapse before one finishes. If your commands exceed that window, switch to the 1-hour cache duration. On tasks with long commands, Anthropic saw cost fall by roughly 20–25 percent after that change. The 1-hour option charges more for cache writes, so choose according to your workload.

**2. Is the compaction summary truncated or absent?**

Compaction (in beta) produces a summary of the conversation, and that summary has to fit within `max_tokens`. Claude Opus 5.6 wrote longer summaries than Claude Opus 5.5 in Anthropic's tests, and at 4,096 it often returned none for a long conversation. Raise the value to 16,000 or more:

```json
{"max_tokens": 16000}
```

With effort at `xhigh` or `max`, use 64,000 or more and stream the response. Java and PHP call the field `maxTokens`; C# and Go call it `MaxTokens`.

Then confirm that the value is on the correct requests:

- With on-demand compaction, it belongs on the request that asks for the summary. Your code should also handle a summary that is missing.
- With compaction at a token threshold, it belongs on every request that turns compaction on. A limit that is too low can cut off or drop the summary without raising any error, so a clean error log does not clear this cause.